### Which location does a nested agent search from?

*New to multiagent sessions in Claude Managed Agents. My coordinator sets `user_location`, calls agent B, which sets a different one, and B calls agent C, which sets none. What does C use?*

C uses B's value. The `web_search` setting `user_location` (an approximate place for search) is chosen by fallback: the agent's own value, then its caller's, then the coordinator's. C has none, so its caller B supplies it. If B had none either, the coordinator's would apply.

The `web_fetch` setting `max_content_tokens`, which caps the fetched text that enters context, resolves in the same order. Neither setting is combined across agents, so a thread gets a single value. Domain lists behave differently: allow-lists intersect and block-lists union.